At the weekly forecast meeting, one manager's "yellow" turns out to be another's "red." Viktor oversees eight customer success managers (CSMs), and the inconsistent labels make his portfolio report hard to trust.

Sharing a customized skill in Claude Cowork addresses this. The /pipeline-review skill in the Sales plugin scores account health from usage, tickets, NPS (Net Promoter Score) and the success plan. Once Viktor has edited it with his feedback, the customized version carries his usage thresholds, his risk rules and his summary format. He then shares that /pipeline-review with his teammates. Every CSM scores account health the same way, so red, yellow and green mean the same thing across the whole book of accounts, regardless of which manager ran the review.